Months ago, Olu changed his user npm config so that npm 12 would run Claude Code's install scripts. He is now tidying that config and wants the permission gone.

The permission lives in `allow-scripts`, the list of packages whose install scripts npm may run, and he can reverse it in two ways. If other packages should stay on the list, he sets it again with those packages and without `@anthropic-ai/claude-code`; `npm config get allow-scripts` shows the current entries. If nothing should stay, he removes the whole list:

```bash
npm config delete allow-scripts --location=user
```

Either way has a consequence on npm 12: `Error: claude native binary not installed.` returns after his next Claude Code update, because npm again skips the postinstall step that places the binary. Moving to the native installer avoids this, as its updates don't use npm.